**My understanding is that MCP elicitation could let me approve something like a deletion before the server carries on. Have I got that right?**

You have. Anthropic's Claude changelog gives deleting data and a payment as its two examples of steps that you can sign off on through elicitation. Elicitation is the Model Context Protocol (MCP) feature in which a server pauses partway through a call to show you a form or send you a link. That pause is where your sign-off happens, and the server afterward picks up where it left off. The server must support elicitation for this to work in Claude or Claude Code.